**Isolating the effect of effort in a Claude API test**

To credit a change in cost or pass rate to effort, nothing else in the request can move. If a prompt is reworded or the model is swapped between runs, the result mixes several causes. A fair Claude API effort sweep avoids this by keeping the same model throughout and sending requests that match byte for byte across settings, with one exception: the value of `output_config.effort`.